**Keeping an agent's token narrow**

Brief, not refreshable, and good at one destination: that describes what an authorization server returns when a self-hosted Claude Managed Agents deployment trades a workload authorization grant, a JWT that it signs. The bearer token is short-lived, no refresh token comes with it, and only the MCP server named in `resource` accepts its audience. An extra danger arises if the server issues the deployment's single sign-on tokens as well, since an MCP server could then call the deployment's API. The safeguard is to exclude the `audiences` of the `auth.issuers` entry from agents' tokens.